"We'll switch over, and if something breaks the logs will tell us." That was the plan of a developer moving a recipe-planning assistant to a different cloud backend for its model calls.

The plan is risky in self-hosted Claude Managed Agents. Some features depend on the inference provider, meaning the service that answers your server's model calls (`anthropic`, `bedrock`, `vertex`, `foundry`, or `gateway`), and a missing feature doesn't always cause an error. An agent on a provider that lacks `web_search`, for example, simply runs without the tool.

The developer should list the features the assistant uses, such as web tools, region pinning, model fallback, fast mode and async tools, and check each against the new provider before switching. The same check applies when first choosing a provider. Because support can also vary by model and region, the provider's own documentation needs a look too.